Connected-app suggestions in Claude appear in the conversation thread and depend on what the person is asking about. A connected app is a service the person has linked to Claude, and Claude suggests it when it matches the context of the chat, even if the person never names it. With AllTrails connected, a question about a weekend hike can lead Claude to pull up trails nearby. With Instacart connected, asking for help putting together a dinner can lead Claude to begin building a cart.